**Comment-related refusals: the opening move for each**

Each of the two comment-related refusals on the Security posture page in claude.ai has its own first step. For the message that the page no longer shows a comment for your organization, contact your Anthropic account team. For the message that a comment couldn't be loaded, reload the page and try again. Neither refusal should be answered by clearing the attestation first, because clearing deletes the comment and the deletion is irreversible.